Access to the Claude API came through this morning, and a contractor for an aquarium equipment retailer wants to begin sorting customer questions automatically. The contractor has never logged in to the retailer's help desk and has been making up test messages about leaking filters.

A credential is only one of the prerequisites for ticket routing with Claude. Three more things should be in place first:

- The Anthropic SDK, installed.
- Access to the existing support ticketing system, along with familiarity with it.
- A sample set of historical support tickets for testing.

The contractor's next steps follow from that list: install the SDK, ask the retailer for a help desk login, spend time learning how the system is used, and request an export of past tickets. Those real tickets replace the invented messages as the material that Claude's classifications are tested against.